**New here. My progress panel prints every `agent.message`, but it goes blank for long stretches once async tools are on. Am I dropping events?**

Not necessarily. In a Claude Managed Agents session with async tools, text in a response that also starts a script, or waits for one, might have no `agent.message` event. A panel that is fed only by those events can stay empty while scripts are open.

To make a report more likely, send a message that asks for one. In Python:

```python
client.beta.sessions.events.send(session.id, events=[{
    "type": "user.message",
    "content": [{"type": "text", "text": "Report your progress so far."}],
}])
```

This improves the odds without guaranteeing a report, so the panel shouldn't depend on one arriving.